# How to Get and Use a Zoom Server-to-Server OAuth Token

These steps follow the Authentication Guide in the Zoom plugin, a partner-built plugin in Anthropic's knowledge-work-plugins repository.

**1. Register the app.** Visit the Zoom App Marketplace at marketplace.zoom.us, click **Develop** → **Build App**, and pick **Server-to-Server OAuth**. Write down the Account ID, the Client ID and the Client Secret.

**2. Request a token.** Send a POST to Zoom's token endpoint. The client ID and secret are joined with a colon, base64-encoded, and sent as a Basic `Authorization` header. The account ID travels in the form-encoded body next to the grant type `account_credentials`.

```bash
curl -X POST "https://zoom.us/oauth/token" \
  -H "Authorization: Basic $(echo -n '{clientId}:{clientSecret}' | base64)" \
  -H "Content-Type: application/x-www-form-urlencoded" \
  -d "grant_type=account_credentials&account_id={accountId}"
```

**3. Read the response.** The guide's sample reply has four fields:

```json
{
  "access_token": "eyJhbGciOiJIUzI1NiJ9...",
  "token_type": "bearer",
  "expires_in": 3600,
  "scope": "meeting:read meeting:write user:read"
}
```

The `expires_in` value is in seconds, and `scope` lists permissions separated by spaces. A `refresh_token` field is absent here; the guide shows that field in the User OAuth 2.0 code-exchange response, which otherwise carries the same four fields.

**4. Call the REST API.** In the guide's Node.js `ZoomAuth` example, requests go to `https://api.zoom.us/v2` followed by the endpoint path, with the headers `Authorization: Bearer {token}` and `Content-Type: application/json`. The example takes its credentials from three environment variables:

```javascript
const zoom = new ZoomAuth(
  process.env.ZOOM_ACCOUNT_ID,
  process.env.ZOOM_CLIENT_ID,
  process.env.ZOOM_CLIENT_SECRET
);

const users = await zoom.apiRequest('GET', '/users');
```